A platform lead named Ines has her Datadog keys ready for Claude Tag and has begun drafting a long note that explains Datadog's API, which she plans to paste into each thread so that Claude makes the right requests.

Anthropic's plugin marketplace already has a Datadog plugin for this purpose. The Claude Tag Datadog connector gives Claude access to Datadog's HTTP API, and the plugin is what tells Claude how to call that API, so the two should be paired.

There are two ways to get the plugin. If the connect form, opened from **Organization settings > Claude Tag > Claude's connectors**, offers to include the Datadog plugin, Ines leaves that box selected. Otherwise she adds the plugin on the **Skills and plugins** tab of the Claude Tag admin settings.